**Interrupting, rewinding and closing a TypeScript Agent SDK session**

To interrupt a query in streaming input mode, the TypeScript Agent SDK's `Query` object (the return value of `query()`) offers `interrupt()`. Restoring files to their state at a given user message uses `rewindFiles(userMessageId, options?)`, provided `enableFileCheckpointing: true` is set. An `AsyncIterable<SDKUserMessage>` is passed to `streamInput(stream)`, a task ID to `stopTask(taskId)`, and an optional tool use ID to `backgroundTasks(toolUseId?)`, whose result is a boolean. The one method here with no Promise to await is `close()`.

```typescript
const preview = await q.rewindFiles(userMessageId, { dryRun: true }); // q: Query
q.close(); // returns void
```